**Worked example: following one idea through the MCP Core Primitives Working Group**

Suppose a contributor to the Model Context Protocol (MCP) wants clients to be able to pin a tool's result type and also wants clients to learn a server's tools only when needed. The Core Primitives Working Group (WG) would treat the two halves differently.

**Scope check.** The first half fits. The group's work on tool result stability covers an identity for a result type that clients can compare and pin, along with what stability means for such a type and how compatible and breaking schema changes are classified and signalled. The second half is progressive discovery, in which clients learn a server's tools and resources as they need them. It shares the Improved Primitives roadmap priority area, but it is out of scope for this group and goes to the Progressive Disclosure WG. Any expansion of the Core Primitives group's scope would require Core Maintainer approval.

**Scheduling and triage.** The WG Leads alone decide how the pinning proposal is prioritized, as they do for meeting logistics. If it arrives as an in-scope SEP (a specification proposal), they can triage or close it autonomously, provided the rationale is documented.

**Design.** How the identity works is technical design within scope, so WG consensus decides it.

**Specification change.** The route depends on the kind of change. If the design is additive, WG consensus is followed by Core Maintainer approval. If it is breaking or fundamental, wider review is added to those two steps.

**Membership.** Should the contributor want to become a WG Member along the way, approval comes through WG Member sponsors.